Claude Sonnet 4's 1M token context window reached its platforms in two steps during August 2025. Beta support began on August 12 on the Claude API and Amazon Bedrock. Vertex AI followed on August 26. That second date also brought increased rate limits on the 1M window for Claude Sonnet 4, a change that applied to the Claude API.